Claude Opus 4.6, Claude Opus 4.5 and Claude Sonnet 4.6 share one availability pattern for effort, the parameter that controls tokens spent per response. All three are missing from the Messages API list on Amazon Bedrock and from Microsoft Foundry (hosted on Azure). Every other cloud list for the Messages API or Managed Agents includes them. Claude Opus 4.5 is deprecated on Anthropic-operated platforms, while partner-operated platforms set their own retirement schedules.